**When listing tools outweighs calling them**

An orchestrator that spawns many short-lived subagents can generate more Model Context Protocol (MCP) traffic listing tools than using them, as long as the protocol has sessions. Any server might vary its tools by session, and the client has no advance way to tell which ones do, so each subagent repeats `tools/list` against each server. SEP-2567, created on 2026-03-11, expresses this multiplier on the hot path as `O(subagents × servers)`.